Reviewer assignments for an academic conference go out tomorrow, and a script is still sending abstracts to the Claude API one per request to get a topic label for each. At this pace the organizers will miss the date.

For a job that must finish sooner, one lever is packing several items into one request: a group of abstracts goes in together, and labels for the whole group come back. The caution is that packing changes what the model reads. Claude now sees several abstracts at once where it used to see one, so the packed version counts as an improvement only when the project's eval shows label quality held and a measurement shows the wait fell. Without an eval, the timing is labeled "quality not checked". The companion lever is running independent tasks concurrently, where rate limits become the bound.